Real conversations, not survey responses, are the evidence behind Anthropic's account of the ways university students bring Claude into their academic work. Readers interested in student use of Claude can find this account in Claude Academy's "Collaborating with AI" collection under the title "Anthropic Education Report: How university students use Claude".